A podcast-production agent drafts show notes, then hands the conversation to a second stage with publishing tools. The handoff request sometimes fails with a 400.

Each stage runs on a message thread (beta, Messages API), a server-held conversation whose `system` and `tools` are set at creation. Moving the conversation to a new thread with different values, through the SDK thread helper or a new beta tool runner, invalidates the `thinking` and `redacted_thinking` blocks already in it on these models: Claude Fable 5.2, Claude Mythos 5.2, Claude Fable 5.1, Claude Mythos 5.1, Claude Opus 5.6, Claude Opus 5.5, Claude Sonnet 5.6, Claude Sonnet 5.5 and Claude Haiku 5.5. The create request can then return a 400.

The fix is to leave every block of both types out of the conversation that is sent. The cost is that the model answers without that earlier reasoning. With the helper, start from `params`, because a fork keeps the blocks.